`vault.id()` is the value that `.addVaultId(...)` takes on the Anthropic Java SDK's `SessionCreateParams` builder. The call attaches that vault to the Claude Managed Agents (beta) session being created. A vault contains credentials for MCP server URLs, and a session may attach one vault or several to cover the URLs its agent declares.

```java
var session = client.beta().sessions().create(SessionCreateParams.builder()
    .agent(agent.id())
    .environmentId(environment.id())
    .asyncTools(BetaManagedAgentsSessionAsyncToolsEnabledParams.builder().build())
    .addVaultId(vault.id())
    .build());
```